# Choosing how to cap or stop Claude Approvals spending

Claude Approvals, the GitHub check that reports who must still approve a pull request, draws on the organization's usage credits whenever a policy starts a model run. Two moves that look like savings aren't: observe mode is billed, and billing can start and carries on while usage credits are turned off. The options below match different goals.

**Keep Approvals, with a ceiling.** An Owner sets limits at **Organization settings > Usage** (claude.ai/admin-settings/usage). The organization's spend limit for usage credits covers Approvals. Code Review's limit covers a policy's reviews along with Code Review's other reviews, and is set under **Services** from the **Claude Code Review** row's menu with **Edit spend limit**. Classifier runs have their own limit in the Approvals row's menu, and that row appears without one. An organization billed by a reseller asks the reseller for a limit.

**Keep the policy, without billed runs.** Remove the classifiers, meaning `claude/code_review` and any others that the rules read, from the policy files. This can change who has to approve, and it normally ends automatic Code Reviews too.

**End Approvals in a repository or organization.** Delete the policy files or turn Approvals off, in this order:

1. Where GitHub requires approvals, turn on **Dismiss stale pull request approvals when new commits are pushed**.
2. Remove **Claude Approvals** from the required checks.
3. Turn Approvals off.
4. Dismiss Claude's approving reviews on open pull requests.

Code Review then follows its own settings, and those reviews are still billed.

**Prevent any policy file from starting billing.** An Owner or Claude Ship admin turns off Approvals for the whole organization.